**Q: Sorry if this is basic. The setup for storing Claude's safeguards data in our own S3 bucket asks for a region. What does that choice control, exactly?**

One thing: where your cloud provider stores the objects in that bucket. For customer-owned storage in Enterprise Frontier Safeguards (EFS), a beta feature that keeps a workspace's Sealed Safety Data in a bucket in your cloud account, the region is purely a storage location.

Two things stay as they were whichever region you select. Claude model inference runs where it would have run anyway, and the place where Anthropic processes your data doesn't change. A bucket in `ap-southeast-2`, for example, holds its objects there without moving inference or processing to that region.